Two retired brothers, Tom and Ansel, are planning a trip together over the phone. Each has the Claude app open and wants it to look up destinations online. Tom sees a switch for this in his chat bar. Ansel cannot find one and assumes that something is broken.

The switch is Web Search, which lets Claude find current information online. For a research task such as comparing travel destinations, it should be toggled on in the chat bar before starting, so Tom turns it on and then types his request. A missing switch is expected in the new Claude experience, which has no web search toggle. There, Claude searches the web when it helps. If that is what Ansel has, he has nothing to turn on and can simply ask for the destination comparison.